Deng, a manufacturing engineer, has watched colleagues trade emails with a customer for a week before anyone noticed the part would not suit the shop's equipment. He wants that found out at the start.

Step 4 of the customer-inquiry-intake skill in the Claude for Manufacturing plugin checks manufacturability before anything goes to the customer. Claude compares the request, on whatever is stated so far, with the plant's known constraints: materials, processes, size envelope, demonstrated tolerance capability and certifications held.

Values on the drawing take part in this check. The envelope and the tolerances read off the drawing count as stated requirements and keep their source. A 0.002 in true position read from the key characteristic labelled KC-2, for example, is checked against demonstrated capability like any other stated requirement.